An organization that already marks content with Microsoft Purview sensitivity labels can use those labels to keep files and email away from Claude. An Owner or Primary Owner in Claude does two things under **Organization settings > Data and privacy**: connects the organization's Microsoft Entra tenant, meaning its organization in Entra, and selects the labels. This feature of the Microsoft 365 connector is called sensitivity label blocking. It is offered on Claude's Enterprise plans, though some exceptions apply.